Twice a year, an identity administrator at a publishing house emails managers to confirm who still needs Claude, a routine that misses service accounts and agents entirely. Linx Security handles all of these. It integrates with the Claude Compliance API to govern access across human, non-human, and agent identities in Claude, delivering visibility, risk detection, access reviews, and least-privilege enforcement, which means holding each identity to only the access it needs.

The Compliance API is available to Claude Enterprise plans and Claude Platform customers. For her Claude Enterprise organization, she asks the Primary Owner to enable it from Organization settings > API, since that is the only role allowed to. An access key is created with "+Create key" under Keys, and the Linx Security setup guide walks through connecting the organization.